A PHP storefront and a C# warehouse tool both use Claude, and the developer who took them over can't tell which Google Cloud arrangement they rely on. Searching the code turns up `Anthropic\Vertex\Client` in one and `AnthropicVertexClient` in the other.

Both names point to Claude Models on Google Cloud (Google managed), where Google operates Claude models as part of Agent Platform. That offering uses the Anthropic SDK client `AnthropicVertex`, with these language-specific names:

* C#: `AnthropicVertexClient`
* Go: `vertex.WithGoogleAuth()`
* Java: `VertexBackend`
* PHP: `Anthropic\Vertex\Client`
* Ruby: `Anthropic::VertexClient`

The client name contains `Vertex` in every SDK, all lowercase in Go, so a case-insensitive search finds it in any of these languages. New code for the Google managed offering should use the matching client. A name containing `GoogleCloud` signals Claude Models on Google Cloud (Anthropic managed) instead.